A garden-planning app keeps its infrastructure in Google's cloud, and its lead developer has a project name and a workspace ID for Claude there. Out of habit from an earlier job he reaches for the browser sign-in, then wonders how to aim terminal commands at this setup.

The offering is Claude Models on Google Cloud (Anthropic managed), and the `ant` CLI targets it through two settings:

```sh
export ANTHROPIC_GOOGLE_CLOUD_PROJECT="your-project"
export ANTHROPIC_GOOGLE_CLOUD_WORKSPACE_ID="your-workspace-id"
```

For a single command he can pass `--google-cloud-project` and `--google-cloud-workspace-id` instead. `ant auth login` doesn't apply there. Other credentials can outrank these settings, because `ant` takes the first match: `ANTHROPIC_API_KEY`, `ANTHROPIC_AUTH_TOKEN`, a profile named by `--profile` or `ANTHROPIC_PROFILE`, and Workload Identity Federation variables all come earlier. `ant auth status` shows which source won.